**Telling sub-task messages apart in `claude -p` output**

*I run Claude Code in `-p` mode from a script and some messages don't seem to come from the main task. What are they, and how do I pick them out?*

They are most likely messages from sub-tasks. Claude Code 1.0.17, released June 9, 2025, started emitting sub-task messages in `-p` (print) mode. If your script was written against an earlier version, that would explain why the extra messages look unfamiliar.

The property to look for is `parent_tool_use_id`. It is how sub-task messages were identified when 1.0.17 introduced them, so have your script inspect `parent_tool_use_id` to recognize which messages came from a sub-task.